**Replacing a cleanup script with one setting**

A 3D-printing bureau's agents unpack large model files, check them, and finish within minutes. The bureau is upgrading self-hosted Claude Managed Agents on Docker Compose from 0.16.0 to 0.20.0, and its developer is drafting a nightly script to clear leftovers from the small disk.

Deployments upgrading from 0.16.0 or earlier must leave disk space for each session's `/workspace`, which usually stays for 7 idle days. A week of model files adds up.

A setting already controls that period. `CMA_SANDBOX_WORKSPACE_KEEP`, placed in `.env`, shortens how long workspaces are kept:

```
CMA_SANDBOX_WORKSPACE_KEEP=3d
```

The value `3d` is one example of a shorter period. The bureau still needs enough disk for the workspaces that accumulate within whatever period it picks.